**`ANTHROPIC_BASE_URL` and context window size**

`ANTHROPIC_BASE_URL`, when set to an LLM gateway or another proxy, doesn't change the context window Claude Code assigns to models it recognizes: each gets the same window it has on the Anthropic API. Models that default to the 1 million token window, such as Sonnet 5 and later, receive it with no `[1m]` variant. A model that reaches 1M only through its `[1m]` variant, such as Opus 4.6, runs at 200K without it.